**Q: The AWS URL for editing a Managed Agents session has a region and a session ID, but I don't see a workspace anywhere in it. How do I say which workspace I mean?**

On Claude Platform on AWS the workspace goes in a header. Anthropic's example for Update Session, an operation in the Managed Agents beta, adds this line to the curl call:

```bash
-H "anthropic-workspace-id: $ANTHROPIC_AWS_WORKSPACE_ID"
```

The header name is `anthropic-workspace-id`, and the example fills it from the environment variable `ANTHROPIC_AWS_WORKSPACE_ID`. The URL, `https://aws-external-anthropic.$AWS_REGION.api.aws/v1/sessions/$SESSION_ID`, carries only the region and the session ID as variables. Google Cloud (Anthropic managed) handles this the other way: its example places the workspace ID in the URL path and sends no such header.